**Q: I assumed the product-legal launch review would just carry on even if our config file still has the template placeholders in it. Is that right?**

No. The first step of the launch-review skill in Anthropic's claude-for-legal repository is to load `~/.claude/plugins/config/claude-for-legal/product-legal/CLAUDE.md`, and the skill tells Claude to stop if that file still holds placeholders. Once the file is filled in, the skill reads four sections from it. `## Review framework` gives the categories to check. `## Risk calibration` records what blocks a launch and what is only FYI at this particular company. `## Launch review process` sets the output format, and `## Escalation` says when to route an issue up.